**Q: Besides safe retries, does choosing my own task ID make an MCP client any easier to write?**

Yes, according to SEP-1686, the Model Context Protocol tasks proposal created 2025-10-20. A task ID is the handle a client uses to check a request's status and fetch its result. When the client generates it, there is no need to correlate the initial response with an identifier or parse that response for a server-assigned value before polling.

The proposal calls this particularly valuable in asynchronous programming models, where the client may want to store the task ID before any response has arrived. Note that SEP-1686 is a historical record of the experimental tasks feature in the `2025-11-25` specification, and the current specification holds the authoritative requirements.